In the output template of `/draft-offer`, a skill in Anthropic's HR plugin, the Compensation Package is a table with five rows:

```markdown
| Component | Details |
|---|---|
| **Base Salary** | $[X]/year |
| **Equity** | [X shares/units], [vesting schedule] |
| **Signing Bonus** | $[X] (if applicable) |
| **Target Bonus** | [X]% of base (if applicable) |
| **Total First-Year Comp** | $[X] |
```

Base salary is given per year, equity pairs a share or unit count with a vesting schedule, and both bonuses appear only if applicable.